The `scribe` skill in the partner-built Zoom plugin for Claude, kept in the anthropics/knowledge-work-plugins GitHub repository, includes a file of high-level scenarios for Zoom Scribe transcription. It describes six of them: on-demand upload transcription, batch S3 archive transcription, Zoom recording export followed by re-transcription, compliance and quality-assurance (QA) processing, a customer support voice-to-insights pipeline, and an incremental transcript built from browser microphone audio. Each scenario states when it applies and then gives a flow, a chain of skills, or preferred settings.